**Q: My Claude Code session has an ask rule for one exact shell command, and there's also a wider deny rule that happens to include that command. I figured the more specific rule wins and I get a prompt. Is that how it works?**

The deny rule wins. Claude Code 2.1.319 (November 6, 2026) changed how a session's exact ask rule for a Bash or PowerShell command is handled: when a broader deny rule covers the command, it is refused, not asked about.

An exact session ask rule therefore doesn't carve a prompt-me exception out of a wider deny. If a command you expected to approve is being refused, look for a broader deny rule that covers it. The change applies to both Bash and PowerShell rules.